Setting up and tearing down a video client along with a React component is handled by one `useEffect` hook in the Next.js App Router example of the partner-built Zoom plugin for Claude, kept in Anthropic's knowledge-work-plugins repository. Setup awaits `zmClient.init('en-US', 'Global', { patchJsMedia: true })` on a client obtained from `ZoomVideo.createClient()`. Teardown happens in the function that the effect returns, which runs `ZoomVideo.destroyClient()`. The `ZoomVideo` object is the default import of the Zoom Video SDK package, `@zoom/videosdk`.